How widely is this thing used? A district technology director asks that question before piloting an AI assistant for teachers, because she doesn't want her schools to be among the first to test it.

For MagicSchool, an AI copilot for educators and students that runs on Claude, Anthropic's case study reported four measures of scale. It counted 7 million educators actively using the platform and 13,000+ schools and districts. It also reported over 100 million AI-powered engagements, and millions of students reached through teacher-guided AI interactions.

The figures measure different things, so the director notes them separately: educators, institutions, engagements and students. The student figure refers to interactions that teachers guide. All four numbers are as reported in the Anthropic case study.